A Claude plugin's `README.md` is shown by Anthropic's directory as the description of the plugin's listing. It should cover three points: what the plugin does, how to use it, and what data it sends. The README of a fictional Expense Reports plugin handles the third point in a section like this one:

```markdown
## Data

The plugin sends receipt details and report fields to your Example Corp
account through mcp.example.com. It stores nothing itself.
```